The token attached to a tool call on a self-hosted Claude Managed Agents server can identify who created the session. That caller's subject appears as `actor_sub`, and the `issuer_url` of the `auth.issuers` single sign-on entry used at sign-in appears as `actor_iss`. A receiver shouldn't read either one as evidence that the caller approved this particular call. The switch that controls both claims is `agent_identity.actor.enabled`, whose default of `true` adds them.